**Is `tool_choice` `any` compatible with seeing Claude think?**

*I know naming one specific tool forces a call. I figured `any` was looser and would let Claude reason before picking from my search and calculator tools. No thinking block shows up, though.*

`any` has the same effect here as a named tool. On the Claude API, setting `tool_choice` to either one forces a tool call, and the response starts with that call, which is one cause of a missing thinking block.

Set `tool_choice` to `auto` and move the rule into the prompt, for example: "Call the calculator tool whenever the question involves arithmetic." A thinking block still isn't guaranteed under `auto`, because adaptive thinking lets Claude skip thinking on requests it can answer directly.